**Console spans for Claude calls in Ruby, built one object at a time**

Printing every span of an Anthropic Ruby SDK program to the console takes an exporter, a processor that wraps it, and a registration step that happens before the first traced call. Local variables make the order easy to follow. The exporter class is `ConsoleSpanExporter`, the processor class is `SimpleSpanProcessor`, and the method that registers the processor is `add_span_processor`.

```ruby
OpenTelemetry::SDK.configure do |config|
  exporter = OpenTelemetry::SDK::Trace::Export::ConsoleSpanExporter.new
  processor = OpenTelemetry::SDK::Trace::Export::SimpleSpanProcessor.new(exporter)
  config.add_span_processor(processor)
end
```